**How do I see which Slack channels one of our Claude Tag Bundles is hooked up to?**

Call the List Bundle Targets endpoint of the Claude API, a beta endpoint:

```
GET /v1/organizations/claude_tag/bundles/{bundle_id}/targets
```

Replace `{bundle_id}` with the identifier of the Bundle you care about, which starts with `capp_`. The response lists the Bundle's targets, meaning the Slack channels and Slack workspaces that the Bundle is attached to, so you get workspaces as well as individual channels. Each entry is called a Bundle Target. Only channels and workspaces that your organization owns show up in the list.